A shared channel, meaning a Slack channel shared with another workspace, differs from other channels where Claude Tag Bundles are concerned. Bundles are named sets of access (connectors, repositories, plugins, credentials, domains) that are attached to a channel or to a whole workspace. Sharing the channel changes which Bundles apply in it. Plan for this when managing attachments with the Claude Tag API, which is in beta and available to Claude Enterprise organizations only.